# Memo to the team: what our tool names reveal once Claude tracing is on

We are about to enable OpenTelemetry tracing for our Claude API traffic. A span is one step in a request's trace, such as a model request or a tool use, and a setting called the content mode controls whether spans include model prompts and responses. Please read these points before the rollout.

**There are two modes, and nobody gets prompts by accident.** Metadata only is the default, and the Anthropic SDK calls it `metadata_only`. Full content is the other choice, written `content` in the SDK. The mode belongs to each destination and each SDK client, and whoever adds the destination or configures the SDK picks it.

**Metadata only still exports words we typed.** Along with identifiers, timing, status, and token counts, spans carry the names and descriptions of our agents and tools and the names of our MCP servers. A tool description is visible in the observability platform even when no conversation is.

**The Content tag marks what the switch adds.** When you look up an attribute in Anthropic's OpenTelemetry span reference, a Content tag means the attribute holds prompts or responses. Full content is the mode in which spans include that material, on top of everything Metadata only provides.

**Ask for Full content when the task calls for it.** It lets you see why a run failed or ran slowly, read a conversation from start to finish, and build evals from real traces. After export, the observability platform holds those prompts and responses under its own access and retention settings, so the person requesting the change should confirm that those settings meet our organization's requirements.